**I run recruiting for a small team and we keep everything in Ashby. If I hook it up to Claude, which of our data would Claude actually be able to see?**

Ashby's listing in the Claude marketplace says the connection gives instant access to your ATS (applicant tracking system) data, and it names four kinds: the pipeline, candidate profiles, open roles and applications. The listing introduces that list with "including", so these are the named examples. It also describes the data as live recruiting data. How much of it Claude reaches for you personally depends on your own Ashby account, since the listing states that every request respects your existing permissions.